Tom coordinates a kitchen renovation business with four crews. During a planning chat with Claude, he realizes that one job has finished, another needs a follow-up visit, and a third has a supplier delay worth recording. He does not want to leave the conversation to open his project tracker and make each edit himself.

His tracker is a Notion database, so the Notion connector from the Claude marketplace can help. Its listing says the connector keeps projects moving by creating tasks, updating statuses, and adding notes to Notion databases directly from chat. Tom can ask Claude to mark the finished job as done, create a task for the follow-up visit, and add a note about the delay, all within the same conversation.